To ship a Claude Code plugin that starts disabled when the user hasn't made a choice, set `defaultEnabled` to `false` in the manifest, `plugin.json`; leaving the key out gives `true`. To hold users on one release until you publish a change, fill in the `version` string. Three kinds of plugin aren't held this way: those loaded in place from a marketplace added from a local path, those from a claude.ai-hosted marketplace, and those whose source is a `command` source.